Each variant of the Claude API tool search tool has its own ceiling on input length. The tool lets Claude find tool definitions on demand, and it comes in a regex form and a BM25 form. A regex pattern can be at most 200 characters long, while a BM25 query can run to 500 characters. The regex variant is declared in the `tools` array like this:

```json
{
  "type": "tool_search_tool_regex_20251119",
  "name": "tool_search_tool_regex"
}
```